The `single_loop/` directory belongs to the support-desk example in Anthropic's single-agent-loop-kit. It shows one end state: the same Tamberwick Home support agent, built as a single loop. Its counterpart is `app/`, where the agent begins as a router with six subagents. The kit aims to move such systems toward one agent loop that loads skills and tools on demand, though it does not assume that a single loop always wins.